Closing the tab at the wrong moment can leave a session idle with no chart in the assistant-ui × Claude Managed Agents quickstart, since the result for the custom tool `show_chart` was never sent. Opening that chat again resolves it, because pending custom tools get answered by the controller when it attaches. Replies landing all at once, without an error, point to an organization whose streaming gate is off. Total silence calls for a look at DevTools → Network, where a healthy live tail shows as a pending `text/event-stream` request named `stream`.